**Troubleshooting 403 and 404 from the Compliance API settings endpoint**

This entry covers errors from `GET /v1/compliance/organizations/{org_uuid}/settings`, the Claude Compliance API call that returns the settings enforced for one organization.

**Symptom: 403 Forbidden.** The Compliance Access Key lacks `read:compliance_org_data`, the scope that this endpoint checks. Older integrations are a likely case. Until June 30, 2026, the endpoint needed a dedicated scope named `read:compliance_org_settings`. That scope is retired: it cannot be picked or granted at key creation, and a key holding nothing else is rejected with 403. Create a new Compliance Access Key with `read:compliance_org_data` and switch the integration to it.

**Symptom: 404 Not Found for a particular ID.** Check the target. It has to be an organization linked under your parent, and the parent organization itself is not a valid target. Four situations produce an identical 404:

* The organization is unknown.
* The ID is not a valid UUID.
* The organization sits outside your parent's tree.
* Your parent organization has no access to this endpoint.

Because these cases look alike, the status code tells you nothing about whether the organization exists. Compare the ID with the `uuid` values returned by `GET /v1/compliance/organizations`, which lists the organizations that your key covers.

**Symptom: 404 Not Found on every request.** Access to the settings endpoint is switched on per parent organization, independently of the rest of the Compliance API. Other Compliance API calls can succeed while this one is still not enabled for you. Contact your Anthropic representative when all requests to it return 404.